Before his team upgrades its internal tool servers, Kwame, a security reviewer, has to note whether agreeing on one schema version for Model Context Protocol (MCP) tool definitions opens any new risk.

SEP-1613, the MCP proposal created on 2025-10-06 and now Final, addressed that question when it made JSON Schema 2020-12 the default dialect (the version assumed when no `$schema` is declared) for embedded schemas. It identified no specific security implications from the change. It went slightly further and called the clarification a minor security improvement: with less ambiguity about the version, implementations are less likely to validate the same schema differently, so behavior becomes more predictable.

Kwame can cite that assessment, adding the proposal's advice to use well-maintained validator libraries and keep them updated. SEP-1613 is a historical record, and the current MCP specification is authoritative.